A platform architect faces a change that touches dozens of services. She is unsure how to divide it among herself, an expensive model and cheaper ones.

Block's division of labor offers a worked example, described by Bradley Axen, its Head of AI Capabilities, in an October 2026 Anthropic interview. It had three layers. A human engineer steered. Claude Fable 5 acted as orchestrator across many sessions and focused on higher-level design: data models, API specs and algorithms. Fable then directed up to dozens of smaller, more cost-effective models like Opus or Sonnet, which did individual tasks such as making the actual file edits and running tests.

Axen contrasted this with the past, when humans had to coordinate that work and models could take on one or a few pull requests (PRs) at a time. He said the arrangement lets engineers focus on hard design decisions instead of mechanical work.